**Q: Smart reports on Claude Enterprise: who can enable, who can use?**

Enabling and using are two different permissions. On Claude Enterprise plans, only Owners and the Primary Owner can turn smart reports and Smart Reports MCP (beta) on or off. When they are turned on, three roles can use them: Admin, Owner and Primary Owner. An Admin can therefore work with smart reports and Smart Reports MCP (beta) but can't switch them on, and needs an Owner or the Primary Owner to do that first. Members with the User role can't use them even after they are turned on, and can't change the setting.